Language inference is Claude's default way of choosing a response language: it looks at the conversation and works out which language to answer in. Production applications on the Claude API should not lean on that default and should state the target language explicitly. The system prompt, the instruction text sent alongside the conversation's messages, is the most reliable location for it. An instruction placed there stays stable across every turn, from the opening message to the last.